**Worked example: a non-lawyer runs the ip-legal clearance skill**

A user whose Role is set to Non-lawyer types the example command for the `clearance` skill, part of the ip-legal plugin in Anthropic's claude-for-legal repository:

```
/ip-legal:clearance "APEXLEAF for an outdoor apparel line, planned launch US + EU"
```

The skill performs a first-pass trademark triage. Before any output is issued, it has Claude read `## Who's using this`. A Role of Non-lawyer triggers the non-lawyer gate, so Claude is to warn that the output is a research triage, not legal advice. The warning adds that adopting, filing or investing in the mark on the triage alone has legal consequences, among them being sued for infringement over a mark that "passed" the check, and that a registered trademark attorney needs to evaluate first.

Next comes a 1-page brief for the user to bring to an attorney, intended to cut the time that conversation takes. For APEXLEAF it would state the mark, the goods/services and classes, any knockout issues (intrinsic bars such as descriptiveness), any similar marks surfaced, what was and wasn't searched, and the three questions to ask the attorney. The brief accompanies the full triage memo, since the skill says "Do not withhold the analysis."

Because the EU is in scope, the memo flags that foreign analysis is required and goes no further on local-law bars such as translation-of-foreign-equivalents.

If no matter is active, the memo is saved under this pattern and the path is shown to the user:

```
~/.claude/plugins/config/claude-for-legal/ip-legal/outputs/clearance-<mark-slug>-YYYY-MM-DD.md
```

With matter workspaces enabled and a matter active, it goes to `matters/<matter-slug>/outputs/` inside the same `ip-legal` folder under the same filename pattern, and the matter's `history.md` gains a one-line entry.